Before her architecture firm rolls out Claude in Slack, an office manager collects questions from colleagues. Two keep coming up: will our chats teach the next model, and does any of this expire on its own?

For Claude Tag, the Claude app that works in Slack channels, Slack conversations with Claude aren't used to train Anthropic's models by default. Anthropic's model training policy describes when data is used.

On the second question, Claude Tag data, which includes conversation transcripts and the memory notes Claude keeps for channels, is kept until an admin action deletes it. There is one condition to check: an organization may have a retention period set for sessions, so she should find out whether her firm has one before telling colleagues how long data stays.